**Total duration didn't move, so was the experiment a failure?**

*We always judge Claude API changes by end-to-end duration. We tried streaming plus a different thinking display, the duration stayed flat, and I'm about to revert.*

Hold off, because end-to-end duration is the wrong headline figure for this kind of change. Streaming and thinking display (what is shown while the model reasons before answering) mostly change how long the wait feels. Judge them first on the time until the user sees anything at all.

Keep two more measurements next to that one: time to first text, meaning when the answer itself begins, and time to finish. They are secondary, but they matter, since a display setting can make the answer arrive later. Run your quality eval on the change as well.